**Q: Latest Claude API response came back with no `container`. Should I clear my stored container ID?**

Keep it. The `container` on a response identifies the sandbox used by code execution, and a later response in the same conversation may not include one. In a manual tool-use loop the rule is to send the last `container.id` you received as the `container` parameter on every later request, even when that ID came from several responses back. Update your stored value only when a response brings a container, and leave it alone otherwise. This matters when you resume a `pause_turn` response: without the ID, the resumed turn runs in a new container and the files written before the pause are gone.